**Q: My app is instrumented with OpenTelemetry. When Claude Code runs it through the Bash tool, its telemetry never reaches my collector, even though I exported the endpoint before launching `claude`. Shouldn't child processes inherit that?**

Not here. Claude Code doesn't pass `OTEL_*` environment variables to the subprocesses it spawns, including the Bash tool, hooks, MCP servers and language servers. Your application therefore doesn't inherit Claude Code's exporter endpoint or headers. If it needs to export its own telemetry, set the variables directly in the command that runs it:

```bash
OTEL_EXPORTER_OTLP_ENDPOINT=http://localhost:4317 OTEL_EXPORTER_OTLP_HEADERS="Authorization=Bearer your-token" ./my-app
```

Here `./my-app` stands for your application's command.